A logistics company runs a route-planning service in Kubernetes. Its spiffe-helper sidecar already writes an Idira Secure Workload Access (SWA) identity token to a file, and the developer now has to tell the Anthropic SDK where that file is and which identity to act as.

Workload Identity Federation exchanges the token, a short-lived JWT called a JWT-SVID, for an Anthropic access token. In the file-based setup, five environment variables on the workload configure the SDK:

| Variable | Value |
| --- | --- |
| `ANTHROPIC_FEDERATION_RULE_ID` | The federation rule's ID |
| `ANTHROPIC_ORGANIZATION_ID` | The organization's ID |
| `ANTHROPIC_SERVICE_ACCOUNT_ID` | The Anthropic service account's ID |
| `ANTHROPIC_WORKSPACE_ID` | The workspace's ID |
| `ANTHROPIC_IDENTITY_TOKEN_FILE` | `/run/swa-agent/anthropic/token` |

The service account value refers to the Anthropic account, not the pod's Kubernetes service account. The Claude Console's **Connect workload** wizard shows a test snippet from which the IDs can be copied.